**Surely the two Bedrock routes to Claude support the same models for compaction that retains recent turns?**

They don't. Keep-tail compaction (beta `compact-2026-09-04`, which summarizes older turns and keeps the latest ones word for word) has one model list for Amazon Bedrock and another for Amazon Bedrock (bedrock-runtime).

- **Only on bedrock-runtime:** Claude Fable 5.2, Mythos 5.2, Opus 5.6, Opus 4.6, Sonnet 5.6 and Sonnet 4.6.
- **Only on plain Amazon Bedrock:** Claude Mythos 5.
- **On both:** Claude Fable 5.1, Fable 5, Mythos 5.1, Opus 5.5, Opus 5, Opus 4.8, Opus 4.7, Sonnet 5.5, Sonnet 5 and Haiku 5.5.

On bedrock-runtime you reach the feature through the InvokeModel API and put the beta in the request body.